Amazon Bedrock (bedrock-runtime) and Amazon Bedrock both list streaming refusals for Claude's Messages API, with the status Available for all models. In a streaming refusal, a safety classifier stops a response as it streams, and the stream ends with `stop_reason` `"refusal"`. The `message_delta` event brings `stop_details`, with its `category` and `explanation`. Managed Agents has no entry for streaming refusals on either Bedrock platform. Claude Platform on AWS is a separate platform, and it does list Managed Agents, in beta.